A real-estate startup runs an agent that answers questions about property listings. Every time a buyer opens a new conversation, the app sends the same floor plan image and inspection report again.

On a self-hosted Claude Managed Agents server, the Files API (in preview) removes this repetition. A client uploads an image or a document once, then shows it to the agent in any message by the file's ID. The floor plan goes up a single time, and later conversations refer to it.

The Files API suits three needs:

- An agent should read images or documents.
- An agent should work on files in its sandbox and return the results.
- A file should be reused across messages or sessions without another upload.

The listing app matches the first and third. Sandbox work on the report with returned results would match the second.